Adspirer, offered on the Claude marketplace as the Adspirer Ads & Performance Marketing Agent plugin, is presented in its listing as a performance marketing and paid media agent. The listing names four things it does with advertising campaigns: it plans, launches, manages and optimizes them "across every major ad platform." Adspirer also reports on all of those platforms in one place, according to the same description.